Rosa maintains a data pipeline and had grown used to the way Claude Code, Anthropic's agentic coding tool for the terminal, kept track of multi-step work. After an update she noticed that tracking had changed in the middle of a busy week, and she wanted the earlier behavior back until she had time to adjust.

The change came from Claude Code 2.1.16, which added a new task management system with new capabilities such as dependency tracking. Version 2.1.19 then added an environment variable for people in Rosa's position: `CLAUDE_CODE_ENABLE_TASKS`, which could be set to `false` to keep the old system.

```bash
CLAUDE_CODE_ENABLE_TASKS=false
```

The 2.1.19 release notes described this as a way to keep the old system temporarily, so it offered Rosa a transition period and not a lasting choice.